**Why a tissue-matched reference matters for deconvolution**

A tissue-matched single-cell reference is the recommended remedy when estimates of cell type proportions across spatial spots turn out badly. Many spatial platforms have multi-cellular resolution, so the proportions at each spot are estimated from annotated single-cell data, and a mismatch between that data and the spatial sample is given as the cause of bad estimates. This diagnosis comes from the scvi-tools skill in Anthropic's bio-research plugin, whose spatial deconvolution reference lists it as "Poor deconvolution", with the cause "Reference doesn't match".